The Schwab Advisor Services connector for Claude, which links Schwab Advisor Center® information to Claude for advisors who custody with Schwab Advisor Services, has an activation process that begins with Schwab. A firm starts it by contacting Schwab at 1-800-647-5465 and choosing option 4. The listing adds a condition: a firm principal will be required to approve the firm's activation.